**Create a Dream on Google Cloud (Anthropic managed)**

The Google Cloud (Anthropic managed) form of Claude's beta Create a Dream endpoint sits on `claude.googleapis.com`, with the project and the workspace ID in the URL path. It starts a dream, an asynchronous job that reorganizes a memory store using past sessions. Authentication is a bearer token printed by `gcloud auth application-default print-access-token`. The request also sends `anthropic-version: 2026-10-21` and `anthropic-beta: dreaming-2026-04-21`. IDs and the model value below are placeholders.

```bash
curl https://claude.googleapis.com/v1/projects/$ANTHROPIC_GOOGLE_CLOUD_PROJECT/locations/global/workspaces/$ANTHROPIC_GOOGLE_CLOUD_WORKSPACE_ID/invoke/v1/dreams \
    -H 'Content-Type: application/json' \
    -H 'anthropic-version: 2026-10-21' \
    -H 'anthropic-beta: dreaming-2026-04-21' \
    -H "Authorization: Bearer $(gcloud auth application-default print-access-token)" \
    -d '{
          "inputs": [
            {"type": "memory_store", "memory_store_id": "memstore_..."},
            {"type": "sessions", "session_ids": ["sesn_..."]}
          ],
          "model": "string"
        }'
```